**A coworker told me that after `/cd` you have to resume the Claude Code session before the new project's hooks and MCP servers load. Still true?**

That advice describes versions before Claude Code v2.1.246. Back then, `/cd` (the command that moves a session to a different primary working directory) left the new directory's settings, hooks, MCP servers, and skills unapplied until you resumed the session. Its trust prompt also didn't show what the directory's settings would activate.

From v2.1.246 on, the new directory's project configuration applies as soon as you move, and the trust prompt for an untrusted directory lists the allow rules, additional directories, hooks, and helper commands involved. If you still see the old behavior, check your version.